Maieutic, Paula Vásquez-Henríquez's coding education IDE from the Built with Opus 4.7 hackathon, gives instructors a live dashboard. Each student has one row containing a one-sentence cognitive summary, for example "written the spec three times, still hasn't considered empty input". Teachers can click on an individual student to monitor that student's interactions with Claude. Claude also analyzes the full cohort and surfaces misunderstandings shared across the class.